Among Opus, Sonnet and Haiku models, fine-grained tool streaming on the Claude API (tool input sent unbuffered and unvalidated) is supported by thirteen. Opus: claude-opus-5-6, claude-opus-5-5, claude-opus-5, claude-opus-4-8, claude-opus-4-7, claude-opus-4-6 and claude-opus-4-5-20251101. Sonnet: claude-sonnet-5-6, claude-sonnet-5-5, claude-sonnet-5 and claude-sonnet-4-6. Haiku: claude-haiku-5-5 and claude-haiku-4-5-20251001. The feature is turned on per tool with `eager_input_streaming`.